`BetaToolRunner` is the beta helper in the Go SDK's `toolrunner` package that automates the tool use loop against the Claude API. Whenever Claude calls a tool, the runner executes that tool and then appends both the assistant message and the tool results to the conversation on its own. It does this every time. Application code that loops around the runner therefore has no point at which it can refuse a call; a refusal has to happen inside the tool's handler function.